# Reference card: three names to keep apart in Claude Managed Agents

Claude Managed Agents is in beta (beta header `managed-agents-2026-04-01`). This card covers one agent field, one event type, and one list filter. The code uses the Python SDK, with `client` as the SDK client and `session` as an existing session.

## `system`: a field on the agent definition

This field sets the agent's top-level system prompt. Write `System` in C# and Go, and `system_` in Ruby. Sending a `system.message` event later doesn't replace the prompt.

## `system.message`: an event that you send

On a model that supports it, this event adds system-level context to a session. It goes through the ordinary send method, `client.beta.sessions.events.send`. The call below tells the agent the user's timezone:

```python
client.beta.sessions.events.send(
    session.id,
    events=[
        {
            "type": "system.message",
            "content": [
                {
                    "type": "text",
                    "text": "The user's current timezone is America/New_York.",
                },
            ],
        },
    ],
)
```

## `types`: a filter on past events

When you list a session's past events, this filter limits the result to the event types that you name. Its spelling varies by interface:

| Interface | Filter name |
|---|---|
| Python | `types` |
| curl | `types[]` |
| CLI | `--type` |
| C# and Go | `Types` |

A review of tool activity needs two values, one for the calls and one for their results. Pass both, then loop over `events.data`:

```python
events = client.beta.sessions.events.list(
    session.id,
    types=["agent.tool_use", "agent.tool_result"],
)
for event in events.data:
    print(f"[{event.type}] {event.processed_at}")
```